**Q: How do I log the Sentry triage quickstart for Claude Managed Agents back in to Sentry after its stored OAuth credential stops refreshing?**

Archive the old credential and run setup again. You need the vault ID first, which is in `claude-lock.json` under `./vaults/sentry-triage.yaml`. Then, from `managed-agents/sentry` in the anthropics/claude-quickstarts repository, use the `ant` CLI:

```bash
ant beta:vaults:credentials list --vault-id <vault-id>      # find the credential ID
ant beta:vaults:credentials archive --vault-id <vault-id> --credential-id <credential-id>
./agents/setup.sh
```

The archive step is what makes this work. `setup.sh` creates an OAuth credential only if the vault has none. Once the old one is archived, the vault no longer lists an active credential for the MCP URL, so `setup.sh` opens the browser authorization again.